A desktop writing assistant on Claude Fable 5.1 never touches its message history, yet it loses earlier reasoning mid-session. Two habits stand out: it rebuilds its instructions from a template with the current word count on every call, and it adds tools when the user connects a citation plugin.

Both habits break preserved thinking, the Claude API check active on Claude Fable 5.1. A `thinking` block's `signature` records more than messages: it also covers the top-level `system` prompt and the set of `tools`. A re-rendered `system` prompt changes the first, and a tool list that grows when a plugin connects changes the second. The API recomputes the record, finds a mismatch, and either drops reasoning (`drop_block`) or fails the request (`error`).

The assistant should resend the same `system` prompt and the same set of `tools` throughout a conversation.